A missing-key error appears in the handler of a sports league's fixture-entry bot on the first request after an upgrade. The handler looks inside each request's input for the action to perform. That suited the `computer_20251124` version of Claude's computer use tool, whose `tool_use` blocks contain:

```json
{"name": "computer", "input": {"action": "left_click", "coordinate": [500, 300]}}
```

The `computer_toolset_20260801` toolset exposes each action as its own member tool. The action name moves from `input.action` up to the block's `name`, and the block gains a `toolset_name` field:

```json
{"name": "left_click", "toolset_name": "computer", "input": {"coordinate": [500, 300]}}
```

The handler should dispatch on `name` together with `toolset_name`. Member inputs no longer include `action` at all. The remaining fields are unchanged, so the code that reads `coordinate` and performs the click can stay as it is.